The bot on a travel agency's site runs on hand-written phrase lists. A developer added forty ways of saying "change my flight", yet it still fails on "My sister's wedding moved, and we might want to add two nights somewhere warm." The agency is now comparing large language models (LLMs) for a replacement.

Two considerations favor Claude over other LLMs for support chat like this. If natural, nuanced conversation is a priority, Claude's sophisticated language understanding allows context-aware conversations that feel more human-like than chats with other LLMs. If queries are often complex and open-ended, Claude can handle a wide range of topics without scripted responses and without extensive programming of every permutation of what a user might say. On Claude Platform, the developer instead defines the tasks in the ideal conversation, then prompts and evaluates Claude on each one.